**"Technical issue" feels far too broad for routing. Is it reasonable to go a level deeper when classifying tickets with Claude, and what would that look like?**

It is reasonable. User intent categories, the labels for what a customer wants, can be divided into subcategories for ticket routing with Claude. Three examples show the pattern:

- **Technical issue:** hardware problem, software bug, compatibility issue, performance problem
- **Account management:** password reset, account access issues, billing inquiries, subscription changes
- **Emergency support:** critical system failures, urgent security issues, time-sensitive problems

Under this scheme, a customer who forgot a password falls under account management, then password reset. These breakdowns are illustrations. A well-defined category list is crucial for accurate support ticket classification with Claude.